# Design Note: Plan Organizations Before Enterprise Frontier Safeguards Setup

**Scope.** This note applies to a company on Claude Platform that has been approved for Enterprise Frontier Safeguards (EFS), a beta program, and has yet to start setup in the Verification Portal, Anthropic's site for program applications.

**Constraint.** Several setup choices can't be reversed by the customer. Linking an organization is one, selecting **Customer use** is another, and accepting the EFS terms is a third. Planning therefore belongs before the first prompt.

**Decision 1: the terms.** Accept them if the company will use EFS or Enterprise Data Controls. Read what getting access changes for linked organizations before accepting. The data retention exemption for Covered Models, the models that require data retention, doesn't depend on the terms.

**Decision 2: the use of each organization.** Every organization is classed as internal use or customer use, and the answer follows real use. The class matters for the exemption, which covers only internal use organizations. Products for people outside the company count as **Customer use**.

**Decision 3: the organizations to link or create.** EFS is unavailable to an organization until the portal links it to the company. List each organization that needs EFS ahead of time, since a link is both required for use and impossible to undo on your own.

**Dependency between decisions 1 and 3.** When a company picks a new organization, the portal usually creates it at the point where the terms are accepted. Leaving the terms page with **Finish without terms** or **Cancel** creates no organization.